**Extending MCP from outside the MCP organization**

Developers who are not part of the MCP organization may introduce their own additions to the Model Context Protocol (MCP) and govern them independently. MCP governance gives no recognition to this work, which SEP-2133 termed unofficial extensions, as distinct from the official and experimental kinds it defined. That proposal, created on 2025-01-21, also expected externally maintained extensions to arrive at a later stage. It is preserved as accepted, without subsequent protocol changes.